# Checklist for a first Managed Agents launch

Work through these items before running sessions on Claude Managed Agents.

**Send the beta header.** Managed Agents requires `managed-agents-2026-04-01`.

**Skip looking for a viewer switch.** The session viewer, the Claude Console tool for inspecting what an agent did without writing code, is always on for Managed Agents. It is in beta on every model, on the Claude API and on Claude Platform on AWS. Developers and Admins are the roles that can open it.

**Learn the data handling terms.** Managed Agents covers `/v1/agents`, `/v1/sessions` and `/v1/environments`. It isn't eligible for zero data retention (ZDR), apart from self-hosted Managed Agents under Legacy ZDR. A session is a stateful resource, and its transcript stays until you delete it. HIPAA eligibility is also absent, for all Managed Agents sub-features.

**Cap spend with a session budget.** Don't write a loop that checks usage and stops the session. A budget is a hard dollar cap enforced at public list rates: the platform keeps pricing what the session consumes, and when list cost hits the cap it pauses each thread before that thread's next model request. Enter the amount in cents (`"500"` is $5).

**Ask the agent to report on itself.** Logging instructions in the system prompt direct the agent to summarize its actions and findings, which gives you something to read while debugging. One possible wording:

```text
Before finishing, summarize the steps you took and what you found.
```

**Decide where you will look when something goes wrong.** Start with `session.error` events, the session's channel for errors. Then open the **Tools** tab of the Inspector, the viewer's side panel, to see each tool's failures, which often account for unexpected agent behavior.